Claude Science plugin use was partly reclassified for Claude Enterprise organizations on December 18, 2026. Some of it began counting under the `science` product instead of `chat`, `cowork`, or `chat_cowork_unified`. The change applies to the Usage and Cost Analytics API and to the usage and cost reports of the Claude Enterprise Analytics API. Earlier usage didn't move. A product filter that lists any of the three older values should add `science`, a value that also covers the Claude Science app.